**Running a hook between a batch of tool calls and the next model request**

Claude Code has a point in its agentic loop where all the tool calls in a batch are finished and the model has not yet been sent the next request. A hook placed there runs once for the whole batch, and no matcher applies to it. The event for that point is `PostToolBatch`.